**Checking what is stored for a user profile**

A platform that serves end-users or resale customers through the Claude API can keep a user profile for each of them, and sometimes it needs to see what a particular profile currently contains. To do that, it sends a GET request to `/v1/user_profiles/{user_profile_id}`, filling in the ID of the profile. This operation is named Get User Profile, and the Claude API reference documents it as part of its beta APIs.